A spreadsheet at Zawadi's logistics firm lists outdated vault credentials, but it has only one column of IDs, the ones for the credentials themselves. She wants to write a cleanup script from it and wonders whether that column is enough.

It is not enough for the Claude API's beta Archive a Credential endpoint, which takes two path parameters, both strings. The first, `vault_id`, is the identifier of the vault containing the credential. The second, `credential_id`, is the unique identifier of the credential to archive. Both go into the URL:

```
POST /v1/vaults/{vault_id}/credentials/{credential_id}/archive
```

Zawadi therefore adds a second column recording which vault holds each credential. Her script then reads a pair of values from every row and substitutes `vault_id` after `/vaults/` and `credential_id` after `/credentials/`.